**Q: Corp dev keeps asking me where the post-closing legal work stands, and there's a board update coming. My understanding is that the export is what the integration-management skill means for me to hand around. Is that so?**

That understanding matches how the skill describes it. The integration-management skill in Anthropic's corporate-legal plugin calls its export "the shareable format" and names three uses it considers suitable: outside counsel, corporate development, or a board integration update. The export is Mode 5, run with the `--export` flag, and it turns the post-closing integration tracker into a flat CSV or a markdown table covering the workplan, consents, contracts or all three.